# Worked example: three warnings after setting up Claude Code behind a gateway

A developer points Claude Code at a gateway that exposes a custom model ID, sets two environment variables, and sees three warnings. Each has a separate cause.

**Warning 1**

```text
Model "<model>" isn't recognized · context assumed to be <N> tokens
```

Claude Code does not know the gateway's model ID, so it assumes a context window (the number of tokens the model can hold at once) and states the figure. The developer compares that number with the model's real window, because an assumed window for a gateway or custom model ID may need correcting. Had the name simply been mistyped, the message would have offered a correction in the form `did you mean "<suggestion>"?`.

**Warning 2**

The developer had exported this value:

```bash
export CLAUDE_CODE_AUTO_COMPACT_WINDOW="50000"
```

Because 50,000 tokens is under the variable's 100k minimum, Claude Code warns that it treats the value as 100k. The outcome differs for a value that isn't a usable size: Claude Code ignores it and issues a different warning, ending in `isn't a usable size, so Claude Code ignores it`.

**Warning 3**

```text
defaultMode ignored · CLAUDE_CODE_SUBPROCESS_ENV_SCRUB set
```

The developer's settings file contains `permissions.defaultMode`, and the shell also has `CLAUDE_CODE_SUBPROCESS_ENV_SCRUB` set. For as long as that variable is set, the default mode from settings has no effect. The same condition can be worded as `permissions.defaultMode doesn't apply while CLAUDE_CODE_SUBPROCESS_ENV_SCRUB is set`. Editing the mode's value in the settings file will not change the result, since the variable is the reason it is ignored.